**`dotnet run --` for the C# MCP client**

`dotnet run -- <server path>` starts the C# example client for the Model Context Protocol (MCP) and tells it which server to connect to. The path goes after `--`. A `.csproj` path selects a .NET server, a `.py` path a Python server, and a `.js` path a Node server. With the weather server from the MCP server quickstart, the command looks like `dotnet run -- path/to/QuickstartWeatherServer`.

```bash
dotnet run -- path/to/server.csproj # dotnet server
dotnet run -- path/to/server.py # python server
dotnet run -- path/to/server.js # node server
```